**`ToolAnnotations`: `read_only_hint` and `destructive_hint`**

`ToolAnnotations` in the MCP Python SDK describes whether a tool changes data, which helps Claude decide when to ask the person to confirm. Every MCP tool should have annotations. `read_only_hint=False` tells Claude that the tool changes data, so Claude may ask for confirmation on each call. `destructive_hint=False` says the tool only adds new data, and `destructive_hint=True` belongs on a tool that edits or deletes existing data. A tool that adds bookings uses this decorator in version 2 of the SDK:

```python
from mcp.types import ToolAnnotations

@mcp.tool(
    annotations=ToolAnnotations(
        read_only_hint=False, destructive_hint=False
    ),
)
```